Tool output returned to a Claude Managed Agents session (beta, Claude API) is not limited to text: image, document and search result blocks are accepted too, all in an optional `content` array. To flag a failed execution, the client sets the optional boolean `is_error`. Both fields exist on `user.custom_tool_result` events and on `user.tool_result` events, the latter valid on `self_hosted` environments only.

```json
{
  "type": "user.tool_result",
  "tool_use_id": "<id of the agent.tool_use event>",
  "content": [{ "type": "text", "text": "Command failed." }],
  "is_error": true
}
```